**Q: One-inch page margins in the `docx` library: what do I set, and where?**

Use 1440 on each side, since 1440 equals 1 inch. Margins are set under `properties.page.margin` in an entry of the `Document`'s `sections` array, next to the `children` that hold the content:

```javascript
const doc = new Document({
  sections: [{
    properties: { page: { margin: { top: 1440, right: 1440, bottom: 1440, left: 1440 } } },
    children: [/* content */]
  }]
});
```

The four keys are `top`, `right`, `bottom` and `left`. This setup comes from the docx-js.md tutorial in the docx skill of Anthropic's Resume Generator demo (claude-agent-sdk-demos repository), which lists consistent margins among its styling principles and calls 1440, or 1 inch, the standard.